A developer at a travel agency has an agent that assembles multi-city itineraries. She wants three things: live progress on the booking screen, a nightly report built from past runs, and a nudge to her backend when a run changes state. She assumes one mechanism must cover all of them.

Claude Managed Agents offers three ways to receive session events, and each matches one of her needs:

- Streaming over Server-Sent Events (SSE), at `GET /v1/sessions/{id}/events/stream`, delivers events in real time, which suits the booking screen.
- Polling, at `GET /v1/sessions/{id}/events`, returns a paginated list of events, which suits the nightly report.
- Webhooks work in the other direction: Anthropic POSTs session state transitions to her HTTPS endpoint, so the backend is told without asking.

In both paths, `{id}` is the ID of the session whose events she wants.